Does the Field monitor quickstart for Claude Managed Agents come with a vault already attached? It does not. The agent definition declares a Notion MCP server, but the `Weekly field digest` deployment references zero vaults as shipped. You can see this in `deployment-weekly-field-digest.yaml`, where an empty YAML list is the value of the vault key, `vault_ids`:

```yaml
vault_ids: []
```